Subtitle files are the whole point of a video captioning tool, yet its developer has been asking the Claude agent to paste them into chat messages and then cutting them out with string parsing.

Claude Managed Agents (beta) has a cleaner route. The agent writes its files to `/mnt/session/outputs/`, and the C# SDK lists them by session:

```csharp
var files = await client.Beta.Files.List(new() { ScopeID = session.ID, Betas = ["managed-agents-2026-04-01"] });
await foreach (var file in files.Paginate())
    Console.WriteLine($"{file.ID} {file.Filename}");
```

`ScopeID` takes the session's ID, and `files.Paginate()` walks through the results. Managed Agents methods under `client.Beta` add their beta header themselves, but this call has an extra requirement: `ScopeID` needs the `Betas` value `"managed-agents-2026-04-01"` passed explicitly. Files can take a few seconds to be listed after the session goes idle, so the tool should list again if a caption file is missing.